**Q: Where do I send comments on a Claude beta feature, and does anyone use them?**

Share them with Anthropic's Support team. That is the route for feedback on Claude features labeled beta as well as those labeled research preview, the two stages some features go through before general availability. The feedback does get used: it helps inform Anthropic's decisions about these features. Anthropic iterates on them according to how they're used and what it hears from users, so the experience may change over time. Not every one of these features graduates, either. Some become a permanent part of Claude, while Anthropic sometimes removes those that don't work out.